A QA analyst asks Claude many quick questions. After a one-line reply no follow-up list appears, while longer answers do bring one. He wants to know where the cutoff is and whether he can move it.

The cutoff is an option of the next-steps plugin, from the anthropics/claude-plugins-community repository, which suggests up to three next prompts above the input box after a turn. The option is `minAnswerChars`, and its default is `80`. The plugin skips suggestions after answers shorter than this value.

At the default, a brief confirmation that falls under `80` produces no list, which explains what the analyst sees. Setting `minAnswerChars` to a lower number lets shorter answers be followed by suggestions. A higher number does the opposite and skips suggestions after more answers.